**Cloud scheduled task (Claude Code)**

A cloud scheduled task, formerly called a routine, is a Claude Code feature that packages three things: a prompt, the repository the prompt works on, and whatever connectors the job needs. Each time the task is triggered, that package runs in the cloud on Anthropic's infrastructure. You write no script, run no server, leave no machine on overnight and maintain no workflow file. Cloud scheduled tasks are a research preview, which means their behavior and limits will keep moving and may change.